# Case study: one bad fallback entry, three SDK outcomes

Suppose three non-streaming Claude clients, written in C#, Ruby and PHP, share a two-entry list for the beta refusal fallback middleware, which retries refused messages on other models. The request sets `speed`. The first entry names only a `model`, and that model doesn't support the requested `speed`.

**The cause.** The middleware makes no adjustments for the fallback model, so the unsupported `speed` produces that model's 400 error. An unsupported effort level fails the same way. Just one setting is translated: `thinking: {"type": "between_tools"}` goes out as `disabled`, unless the entry's own `thinking` applies.

**C#.** This client uses `BetaRefusalFallbackHandler`, with `BetaFallbackState.Create()` and `using (state.Use())`. It moves to the second entry, and if that fails too, it raises the second entry's error. C# resends once without the credit token after a 400 only when the retry has a token and the entry has fields beyond `model`, which this entry doesn't.

**Ruby.** Here `Anthropic::BetaRefusalFallbackMiddleware` receives `Anthropic::BetaFallbackState.new` through `request_options: {fallback_state: state}`. It also continues to the second entry. Should that last entry fail, the caller gets the refusal rather than an error.

**PHP.** If the retry had a token, the 400 triggers one more attempt without it. An error that remains is raised, so the second entry doesn't rescue the call. PHP adds a `fallback` block, and fills `usage.iterations`, only for a retry that carried a token.

**The fix.** Set `speed` or the effort level on the entry itself, choosing what the fallback model supports.